`model.inference_geo` is a field of the agent, the persisted configuration that sessions reference in Claude Managed Agents (beta). It fixes where model inference runs, and data residency is the need it serves. An individual session can override the agent's value. Roster uniformity applies as well, which matters when the agent is configured with a roster of other agents.